Priyanka maintains a small in-house HTTP wrapper that her university lab uses to talk to Claude. She is adding a function that removes an unused agent setup and has to decide which extra header arguments the function should expose.

The Delete Environment endpoint of the Claude API (beta), `DELETE /v1/environments/{environment_id}`, accepts three optional headers. `anthropic-version` is a string. `anthropic-beta` is an array of `AnthropicBeta` values. `anthropic-workspace-id` is a string. All three are marked optional, so Priyanka gives her function two optional string arguments and one optional list argument.

For sensible values she follows Anthropic's example requests, which send `anthropic-version: 2026-10-21` and `anthropic-beta: managed-agents-2026-04-01`. Among those examples, the one for Claude Platform on AWS is the one that also sets `anthropic-workspace-id`, filling it from `$ANTHROPIC_AWS_WORKSPACE_ID`.